**Who retires the old CA, where, and how they find it**

Whether you gave a Claude Enterprise MCP tunnel a CA with its key or a server certificate, the retirement of the old certificate authority (CA) is an Owner's job. Ask only after a tool call through the tunnel succeeds, and hand over the fingerprint you noted when the procedure began, since it identifies which CA to remove. The Owner (or Primary Owner) revokes that entry in the **Certificates** list of the tunnel's page. An install left on the old CA loses requests at once.